MaestrIA, the home repair diagnostics app from Anthropic's Built with Opus 4.7 Claude Code hackathon, has a roadmap that Benjamin Torralbo described in a June 15, 2026 profile. He wants it to grow into new builds, hardware-store integration, formal budgets, contracts, reviews and a certification system. Eventually each trade is to have its own Maestro Mayor, the certified title his carpenter father holds, encoded inside, including carpenters, architects, plumbers, electricians and masons. His prize credits go toward developing the app, digitizing his father's company as a live pilot, and his own technical growth.